**"Model IDs and versioning"**

"Model IDs and versioning" is the Claude Platform reference that explains how three things work: model IDs, aliases, and pinned snapshots. A model ID is the string that identifies a model on a platform. Claude Opus 5.6, for example, has the ID `claude-opus-5-6` on the Claude API and `global.anthropic.claude-opus-5-6` on Amazon Bedrock (bedrock-runtime). Aliases and pinned snapshots are the other two concepts that the reference covers.